The providers section of `promptfooconfig.yaml`, in the claude-cookbooks summarization evaluation published by Anthropic, is where different Claude versions and their settings are configured. This lets the Promptfoo suite test across multiple models or with varying parameters, for example different `max_tokens` values or different effort settings. It is one of four sections in the file, alongside prompts, tests and output.